XML tags such as `<thinking>` and `<answer>` give structure to prompts for Claude, and they can be combined with chain of thought reasoning. The goal of the pairing is a structured, high-performance prompt. This technique is described in the evaluation answers of the Claude Cookbook guide "Retrieval augmented generation" (July 2, 2024), where the generated answer and the reference answer both emphasized it.